A new staff organization for Claude doesn't always inherit the zero data retention that covers the entire organization carrying customer traffic. Inheritance depends on sequence. If an admin creates the internal organization while the terms for Enterprise Frontier Safeguards (EFS, a beta feature) are still unaccepted, Legacy zero data retention (Legacy ZDR) isn't copied over. Only accepting the EFS terms beforehand leads to the copy.